An international master's student who moved abroad for her degree wonders whether she can lead an Anthropic-supported AI group at her university, or whether such roles are limited to certain countries.

Location alone does not rule her out. Students anywhere in the world can apply to any of Anthropic's Claude campus programs. She does need to check two conditions: participants must be 18 or older, and they must have work authorization in their country of study, which for her means the country where she is enrolled. One further limit applies at her level. The Grad and PhD programs may select from a smaller pool of schools during the initial pilot period, so being free to apply does not guarantee that her university is in that pool. The program is closed for Fall 2026.